Thirty-four tools make up the largest group of components in one local meeting-memory plugin for Claude and other connected AI clients. Alongside them come 11 resources, 6 prompt templates and a dashboard built as an interactive MCP App. Those figures appear on the claude.com marketplace listing for Minutes Conversation Memory.